Seven tools make up one Claude marketplace plugin's access to sourced U.S. state income, estate, and inheritance tax reference data. Two of the names begin with "compare": `compare_estate_tax` and `compare_states`. Two begin with "get": `get_estate_tax_profile` and `get_state_tax_profile`. Two end in "dataset_info": `dataset_info` and `estate_dataset_info`. The remaining tool is `compute_state_tax`. Together they form the full tool list of the AdvisorWorld Reference Data plugin.